**Do I have to re-explain our coding standards to Claude Code every time I start a conversation?**

*I keep pasting the same paragraph about our conventions and architecture at the start of each session, and it's getting old.*

No, put that paragraph in CLAUDE.md instead. CLAUDE.md is the project file that the `/init` command creates in Claude Code, and Claude reads it automatically in future conversations. Whatever you document there, such as coding standards, project-specific notes or architectural decisions, influences all of your later interactions without any pasting. As the file collects more of your project's patterns and requirements, Claude becomes increasingly effective on that project.